**Adverse Events and Serious Adverse Events: The Definitions in the NIH/FDA Protocol Template**

The NIH/FDA clinical protocol template bundled with the clinical-trial-protocol skill (in Anthropic's anthropics/healthcare repository) defines two terms that a trial protocol needs: the adverse event (AE) and the serious adverse event (SAE). Because the template is intended for phase 2 or 3 studies under an Investigational New Drug (IND) or Investigational Device Exemption (IDE) application, it adopts the Food and Drug Administration's (FDA's) definitions. It acknowledges that some studies may be better served by the AE definition in the OHRP Guidance on Reviewing and Reporting Unanticipated Problems Involving Risks to Subjects or Others and Adverse Events, or by the ICH GCP (Good Clinical Practice) definition.

The example AE text, citing 21 CFR 312.32 (a), describes "any untoward medical occurrence associated with the use of an intervention in humans, whether or not considered intervention-related."

Seriousness depends on outcome. In the example SAE text, drawn from the same drug regulation, an AE or suspected adverse reaction is "serious" if, in the view of either the investigator or the sponsor, it results in one of these:

- death
- a life-threatening adverse event
- inpatient hospitalization or prolongation of existing hospitalization
- a persistent or significant incapacity or substantial disruption of the ability to conduct normal life functions
- a congenital anomaly/birth defect

A second route covers important medical events that may not result in death, be life-threatening or require hospitalization. They may be considered serious when, on appropriate medical judgment, they may jeopardize the participant and may require medical or surgical intervention to prevent one of the outcomes above. The template illustrates this with allergic bronchospasm requiring intensive treatment in an emergency room or at home, blood dyscrasias or convulsions that do not result in inpatient hospitalization, and the development of drug dependency or drug abuse.